Before a process on an Azure VM or VM Scale Set can federate with the Claude API, it needs a Microsoft Entra token for its managed identity. It makes a GET request with the header `Metadata: true` and the parameters `api-version=2018-02-01` and `resource=api://<APP_ID>`, where `<APP_ID>` is the client ID of the audience app registration. If several user-assigned identities are attached, `client_id=<IDENTITY_CLIENT_ID>` chooses among them. The JSON reply holds the token in `access_token`. The request goes to `http://169.254.169.254/metadata/identity/oauth2/token`, the Azure Instance Metadata Service (IMDS), which is not reachable on App Service, Functions or Container Apps.